The Files API is where developers upload files for Claude to analyze and download files that the code execution tool creates. Files that code execution creates in the Files API persist until you delete them. This differs from container data, meaning the artifacts, uploads and outputs inside the tool's server-side sandbox container, which is retained for up to 30 days.